With a quarter of an hour free before her next call, Aiko wonders whether she can wrap up her training. She is a workplace technology analyst who has finished the lesson "When a new product arrives", and she would like something to mark the end of her study of Claude Enterprise deployment.

The Claude Academy course "Deploying Claude Enterprise with confidence: The five decisions that shape your rollout" closes with two items after that lesson. The first is the course quiz, labeled "Quiz 1 of 1", which makes it the only quiz in the course. Claude Academy lists it at 10 minutes, so the listed time fits her gap. The second item is the completion badge, which the quiz page shows under "Up next".

Aiko's remaining path is to open "Course quiz", take it, and continue to "Completion badge".